Getting back to your everyday `ant` CLI profile after administering a Claude Console organization depends on knowing which profile that was. A sign-in with the `org:admin` scope, such as `ant auth login --profile admin --admin`, changes the active profile, so check before you run it. In the CLI's listing of profiles, an asterisk identifies the one currently active. Note that entry. The listing comes from this command:

```bash
ant profile list
```